**Q: For a Claude message batch, I assumed each item is just a normal Messages request, with model and messages at the top level. Right?**

Not quite: the Messages parameters sit one level down. In the Claude Cookbook's batch processing tutorial (October 8, 2024), which uses the Message Batches API through the Python SDK's beta call `client.beta.messages.batches.create`, each request is a dictionary with two keys. `custom_id` is a string that labels the request, and `params` holds the Messages parameters `model`, `max_tokens` and `messages`:

```python
question = "How do solar panels convert sunlight into electricity?"

request = {
    "custom_id": "question-0",
    "params": {
        "model": "claude-sonnet-5-5",
        "max_tokens": 1024,
        "messages": [{"role": "user", "content": question}],
    },
}
```

A batch is submitted as a list of these dictionaries, passed in the `requests` argument.